**From minutes to weeks: how much a visit date can vary**

Several weeks of leeway might be acceptable for a 6-month follow-up visit, while a pharmacokinetic (PK) study, whose required time points are measured in minutes or hours, may permit little or none. The appropriate leeway depends on what is feasible and on how relevant the time point is to the study's endpoints. These permitted variations are called allowable windows, and the NIH/FDA clinical trial protocol template says every visit should have one stated. That guidance sits in Section 1.3, Schedule of Activities, of the template included in Anthropic's clinical-trial-protocol skill (anthropics/healthcare).